**`ant beta:worker poll` and the agent's shell access**

`ant beta:worker poll` starts a worker for a self-hosted Claude Managed Agents server, and that worker gives the agent an unrestricted shell running under your account. The agent's commands can read and reach whatever you can. On the machine that runs the quickstart stack, this extends to the keys in `.env`. Run workers in a container or VM holding nothing you need to protect, keep the server API key off worker machines, and prefer a disposable machine for local experiments.